**Reference: the tools of the Spara plugin, grouped by subject**

The Claude Marketplace page for Spara (claude.com/marketplace/plugins/spara) offers an "Add to Claude" option and carries the tagline "Build the agents that run your GTM," where GTM means go-to-market. It lists 21 tools by name. The groups below sort those names by the subject that each one mentions.

**Agents (4 tools).** Three names mention agents: `create_agent_folder`, `get_agent_config` and `list_agents`. A fourth, `propose_instruction_edit`, is grouped with them.

**Channels (4 tools).** The channel tools are `create_channel`, `get_channel`, `list_channels` and `update_channel`.

**Leads (2 tools).** The plugin includes `get_lead` and `list_leads`.

**Conversations (2 tools).** Both names are plural: `get_conversations` and `list_conversations`.

**Data fields (2 tools).** These are `list_crm_fields` and `list_data_model_fields`.

**Remaining tools (7).** The last group holds `analyze`, `askQuestion`, `getPage`, `searchDocumentation`, `list_product_demo_features`, `list_voices` and `submit_feedback`.

Adding the groups gives 4 + 4 + 2 + 2 + 2 + 7 = 21.

The spelling of the Spara tool names follows more than one pattern. Most join lowercase words with underscores, as `list_leads` does. Three join words with a capital letter instead: `askQuestion`, `getPage` and `searchDocumentation`. One, `analyze`, is a single word. The most common prefix is `list_`, which begins eight of the 21 names.